To identify a commercial property from its address, or to screen a population of records by geography, property type, performance, vintage or deal structure, an AI can draw on Trepp's coverage of commercial properties, loans, bonds and commercial mortgage-backed securities (CMBS) deals. Both the address lookup and the screening belong to the data layer of TreppMCP, the connector that Trepp lists on the Claude marketplace.